**Cowork Memory and claude-mem**

Cowork Memory, a Claude marketplace plugin that provides persistent memory across Cowork sessions, credits another project as its inspiration. Its listing describes the plugin as "Inspired by claude-mem, rebuilt natively for Cowork." By the listing's account, then, claude-mem supplied the inspiration, while Cowork Memory itself is a rebuild made natively for Cowork.